**Q: Python doesn't always say whether a value can be None. In the run1-toml migration, who decided whether a type was nullable?**

The translating agent didn't decide. Under the Translation Rulebook for porting toml 0.10.2 to TypeScript, in anthropics/code-migration-kit-with-claude-code, nullability and union-type contracts are "looked up, not decided", and the place to look is `migration/inventory.tsv`, the gap inventory. If a code site is missing from that file, the rulebook treats it as an inventory bug. The agent then flags it, applies the most conservative type, adds a `TODO(port)` marker and keeps moving.